Switching to a different effort level partway through a conversation, by way of a per-message effort change, can be rejected by the Claude API when the request has thinking turned off. A model with this restriction needs effort to hold at the level already in effect. The resulting 400 error has this exact text: "messages.{i}: output_config.effort '{level}' differs from the '{current}' in effect before it; effort cannot change when thinking is disabled on this model. Use effort '{current}', or enable thinking."